# Design note: keeping a way back when upgrading self-hosted Claude Managed Agents

**Problem.** Moving a self-hosted Claude Managed Agents deployment to release 0.20.0 runs a migration, which is a database schema change, and there is no way to reverse it. A rollback may depend on restoring a backup. Any data written after the backup is gone once that backup is restored. The server is also unavailable during the switch between releases, so the upgrade is scheduled in a maintenance window.

**Approach: prepare the new release next to the old one.** Before the window opens, extract the new release and give it its own copy of your settings. The old release's materials stay intact for a rollback:

- the old archive
- the old images
- the old settings

Working on copies means that the preparation is finished ahead of the downtime and the previous configuration is still available afterward.

**Tooling.** Two items must be on the machine where the upgrade runs, on either Kubernetes or Docker Compose. One is the new release's `.tar.gz` archive. The other is `age`, an encryption tool that the backup commands call, at version 1.4.0 or later.

**Registry handling on Kubernetes.** Images are built from the new archive, tagged with its release number, and pushed to the registry. The old sandbox image has a second reason to stay there beyond rollback: some sessions that already exist go on using it after the upgrade. A cleanup job that removes previous tags should therefore exclude that image.